Before a script or service can start Claude Code's Remote Control server unattended, someone has to approve it once by hand. Run `claude remote-control` in a terminal under the user account that the script or service runs as, and type `y` at the first-run question; the question doesn't come back after that. Without this step, the script's standard input ends while the question is still waiting, and Claude Code prints:

```text
Remote Control did not start: "Enable Remote Control?" got no answer. Run `claude remote-control` at a terminal and answer y once; it won't ask again.
```